**Keeping an MCP App usable for organizations without Artifacts page listings**

Some users may reach an MCP App only by asking Claude for it in a conversation, because their organization may lack access to the feature that lists apps on the Artifacts page. That feature is the global entry point, a mark placed on one of a remote connector's tools. Developers who add the mark should make sure that their app continues to work when no entry point is present.